**My Zoom app needs to show upcoming meetings, fetch a SIP dial-in address for a meeting, and change a participant's RTMS app status. Which granular scopes go with those calls?**

Each call has its own scope in the granular OAuth scopes reference included in the Zoom plugin for Claude, a partner-built plugin in Anthropic's knowledge-work-plugins repository. "List upcoming meetings" uses `meeting:read:list_upcoming_meetings`. "Get a meeting SIP URI with passcode" uses `meeting:write:sip_dialing`, which carries the `write` action even though the endpoint's name begins with "Get". Updating a participant's Real-Time Media Streams (RTMS) app status uses `meeting:update:participant_rtms_app_status`. All three are also listed with an `:admin` suffix, for example `meeting:write:sip_dialing:admin`, and none of them is listed with a `:master` suffix.